**Reducing the damage from a leaked MCP client credential**

Source code and version-controlled environment files are never the place for a credential that lets an application authenticate for Model Context Protocol (MCP) access; a secrets manager is. Rotation should happen regularly and also right after any suspected compromise, and permissions should be limited to the minimum needed. Where possible, a signed JWT assertion is the better format. These practices apply to the `client_secret` used with MCP's OAuth Client Credentials extension.